Activity types matching `claude_*_viewed` in the Activity Feed of Anthropic's Compliance API follow the loading pattern of each app. One example is `claude_chat_viewed`. Because these activities depend on how an app loads content, a period can contain chat messages and still show no `claude_chat_viewed` activities. That combination does not on its own indicate that the feed or an export of it is missing data, and the volume of activities is not a completeness check.